**Overheard at a whiteboard: how Claude Haiku 4.5 thinks**

**Priya:** Our logic-puzzle feature runs on Claude Haiku 4.5. I want it to reason more before answering. Do I raise effort?

**Marc:** That control isn't there. Claude Haiku 4.5 doesn't support the effort parameter, so it has no default effort either.

**Priya:** What do I use?

**Marc:** Extended thinking, the manual mode on earlier models. You set `thinking.type: "enabled"` and give it `budget_tokens`. The budget is your decision.

**Priya:** And on the newer models?

**Marc:** They use adaptive thinking. The model works out how much to think, and effort steers that choice. With Claude Fable 5.2, Claude Opus 5.6 and Claude Sonnet 5.6, adaptive thinking is always on. Claude Haiku 5.5 is adaptive as well, though it isn't marked as always on.

**Priya:** Suppose I leave effort unset on one of those.

**Marc:** On the Claude API you get the model's default. That is `medium` for Claude Haiku 5.5, Claude Sonnet 5.6 and Claude Opus 5.6. Claude Fable 5.2 starts at `high`.

**Priya:** So staying in the Haiku family, I could have either style.

**Marc:** Yes, depending on the version. Claude Haiku 4.5 is legacy now, and Claude Haiku 5.5 is the current Haiku. Anthropic suggests that anyone on Claude Haiku 4.5 consider migrating, and the Claude Haiku 5.5 migration guide sets out what changes.

**Priya:** Then I'll tune `budget_tokens` for this week's release and read the guide before planning the move.